**Change request review: four proposed savings for a Claude Opus 5.5 research agent**

The agent runs a tool loop on the Claude API with thinking (Claude's reasoning before it responds) and prompt caching. Each proposal is quoted, followed by the reviewer's verdict.

> "Set `max_tokens` once so the entire job can't exceed our allowance."

**Rejected as described.** `max_tokens` is a hard limit, but its scope is a single request, and every request in a tool loop has a separate one. It also covers thinking and text together, so shrinking it too far cuts the answer short.

> "Then add a task budget to guarantee the total."

**Accepted with new wording.** A task budget tells Claude how many tokens the agent loop has available, which paces the whole task. It guarantees nothing, being a target and not a cap. Keep `max_tokens` as the per-request ceiling.

> "Drop to a lower effort level everywhere."

**Accepted after testing.** Lower effort makes Claude think less frequently and more briefly, which trims thinking tokens. Difficult tasks may come out worse, so attach a comparison of levels on this agent's real prompts.

> "Clear old thinking, and adjust the thinking settings per step to save more."

**Split into two decisions.** Thinking block clearing deletes thinking blocks from earlier turns. It has two costs: the reasoning in those blocks is gone for Claude, and the prompt cache misses starting at the first block that was cleared. Varying the thinking settings between steps is a separate threat to caching, because the cache continues to match only if those settings are unchanged. Measure clearing against the cached baseline, and leave the thinking settings constant within a run.